A developer at an architecture firm, Tobias, has two lists of file IDs. One comes from chat messages. The other comes from a project's attachments endpoint, where some entries are of the kind `project_file`. He assumes the second list needs a different lookup and starts searching for one.

He can use a single endpoint of the Claude Compliance API for both lists. `GET /v1/compliance/apps/chats/files/{claude_file_id}` takes one path parameter, `claude_file_id`, a string holding a tagged file ID such as `claude_file_abc123`. Although the path says `chats`, the endpoint also accepts the id of any `project_file` that a project's attachments endpoint returns. Tobias puts either kind of ID in the same position:

```
GET /v1/compliance/apps/chats/files/claude_file_abc123
```

One difference shows up in the response: `purview_sensitivity_labels` is always null for a project file.